**Refused requests for the Claude Meetings assistant**

A request to bring the Claude Meetings assistant into a meeting, or to stop it, can be turned down, and Anthropic's Compliance API keeps a record of each refusal. The cause is given as one of `feature_disabled`, `not_authorized`, `restricted_org`, `external_attendees`, `unverifiable` or `unspecified`, held in a field named `reason`. In the results of `GET /v1/compliance/activities`, these refusals carry the type `meeting_assistant_access_failed`:

```json
{
  "type": "meeting_assistant_access_failed",
  "reason": "feature_disabled"
}
```